Before setting aside an evening for more training, a wedding photographer wants to know what he will be able to do afterward. He can describe how he works, but he has no written record of his choices about AI and no idea whether those choices would hold up on a real job.

The "Putting It All Together" lesson in Claude Academy's AI Fluency for Creative Work course states three learning goals that match his gaps. By the end, he should be able to trace the full analytical flow from articulated practice to documented decisions. He should be able to assemble a personal AI use policy that reflects his specific practice as a photographer. He should also be able to stress-test that policy against realistic situations, which the lesson's exercise has him do with three real ones before he signs it.